**Can I restrict the Claude Microsoft 365 connector to just two or three SharePoint sites?**

You can't. The Microsoft 365 connector offers administrators no way to confine it to particular SharePoint sites. When a person asks Claude to find something in SharePoint, the search runs across your entire tenant, meaning your organization in Microsoft Entra, using the permissions of the account that person connected. What bounds the results is therefore the individual's own SharePoint access, not a site list chosen for the connector. Someone who can open ten sites can have Claude search those ten, and someone who can open one is limited to that one.